**Q: I already run a Standard Webhooks verification library. Do I need a custom verifier for MCP event webhooks, and which headers should I expect?**

Your library works without modification. Webhook delivery in the MCP Events extension (SEP-3415, created 2026-10-05, Final) is a profile of Standard Webhooks, and every delivery MUST include four headers:

- `webhook-id`, which identifies the delivered message
- `webhook-timestamp`, the Unix timestamp of the request in seconds
- `webhook-signature`
- `X-MCP-Subscription-Id`, which carries the subscription `id`

The last one is the only MCP-specific header. It lets your receiver select the correct secret without parsing the body. On the verification challenge for a first subscribe, that `id` is not yet known to you, so check the signature against registered secrets that have no `id` yet.